**Q: I'm new to FHIR and keep getting tripped up on which fields I have to fill in and which I can skip. Can Claude Code help with that, or do I need to memorize it all?**

Claude Code can help once you install the FHIR Developer agent skill. What you are describing is called cardinality: the rules that say which fields are required and which are optional. Cardinality rules are part of the HL7 FHIR R4 knowledge that the skill gives Claude Code, together with FHIR resource structures, meaning how resources are laid out. With the skill in place, Claude Code has specialized knowledge of both the shape of an R4 resource and the required or optional status of its fields while it works on your code.